**How reasoning travels from one request to the next**

On the Claude Messages API, a thinking block carries a signature, an encrypted copy of the full thinking that Claude can pick up in a later turn. Claude keeps that reasoning when the application returns the block. In Python, with `first` as the earlier response and `messages` as the conversation list, the whole content goes back ahead of the next user message:

```python
messages.append({"role": "assistant", "content": first.content})
messages.append({"role": "user", "content": "What if the coupon is $30?"})
```

The blocks are sent exactly as received. That includes blocks whose `thinking` text is empty, as it is when the text is hidden by default. When the next request returns tool results, the thinking blocks are required.

Carrying reasoning forward has three consequences.

The first concerns space. Earlier thinking blocks remain part of the conversation, and they count as input. An application that needs that room back uses thinking block clearing.

The second concerns what came before the blocks. An edit to the system prompt, to the tools, or to an earlier message can make the thinking blocks that follow invalid. Not every edit does so, and the preserved thinking rules tell which ones are safe.

The third concerns the prompt cache. If the thinking type differs between one request and the next, cached messages miss.

A long conversation therefore runs most smoothly when the application appends to the history, leaves earlier content alone, holds the thinking type steady, and relies on thinking block clearing once old reasoning takes up too much input.